**One handler for five differently shaped results**

Rosa writes an activity log for a TypeScript Agent SDK agent that works with a project's documents. Her handler works out what happened by probing for fields ("has `hits`? a search; has `deleted`? a removal"), and it mislabels results when an optional field is missing.

The `Projects` tool states the operation outright. `ProjectsOutput` is a union discriminated on `method`, mirroring the tool's input, with five values: `project_info`, `project_read`, `project_search`, `project_write` and `project_delete`. A `switch` on that field narrows the type. All five variants may also carry an optional `notice` string, so Rosa can read it once before branching.

```typescript
function log(out: ProjectsOutput) {
  if (out.notice) console.log("Notice:", out.notice);
  switch (out.method) {
    case "project_info": return console.log("info", out.name);
    case "project_read": return console.log("read", out.path);
    case "project_search": return console.log("search", out.rag);
    case "project_write": return console.log("write", out.path);
    case "project_delete": return console.log("delete", out.path);
  }
}
```